**Update Google-Managed Data Controls (Claude API, beta)**

Update Google-Managed Data Controls is the beta Claude API endpoint that modifies a user profile's data controls for Claude on Google Cloud's Agent Platform. It uses the POST method:

```
POST /v1/user_profiles/{user_profile_id}/providers/google/data_controls
```

A request can turn a control on or off, or change the encryption key or storage bucket set for a region. The update touches only what the request includes: any control or region left out stays as it is.